An IT administrator has been asked what a PDF citation add-on can actually do once a team connects it to Claude. She wants the list of operations by name, starting with those that touch the files themselves.

The add-on is CiteLLM, a connector in the Claude marketplace. It provides 15 tools, and every tool name begins with `citellm_`. Seven of them concern handling and reading PDFs:

```
citellm_open_pdf_upload
citellm_prepare_pdf_upload
citellm_read_pdf
citellm_read_pdf_pages
citellm_search_pdf
citellm_refresh_pdf_access
citellm_delete_pdf
```

Going by their names, two relate to uploading, two to reading, and one each to searching, refreshing access and deleting. The remaining eight tools carry names about evidence, exports, templates and usage. The shared prefix makes CiteLLM's tools easy for the administrator to recognize in a list.